**Q: If I leave the role out when creating a Claude API service account, what does it get? And how do I make one an admin?**

It gets `developer`. The optional `organization_role` body parameter of Create Service Account (`POST /v1/organizations/service_accounts`) sets the org-level role, accepts `"developer"` or `"admin"`, and defaults to `"developer"`. To request the admin role, state it in the body:

```json
{
  "name": "ci-deploy-bot",
  "organization_role": "admin"
}
```

One caveat applies to that request. Creating an `admin`-role service account may require an interactive credential, which means a user OAuth token or a Console session. Plan for this if you automate creation with a token that comes from a workload identity federation rule.